An agent on a self-hosted Claude Managed Agents server may be unable to start a new subagent even when its existing subagent threads are doing nothing. Idle threads remain in the session's count, and only archiving or termination removes them. By default a session holds 25 such threads, with the agents of dynamic workflow runs left out of the tally. The cap, adjustable between `1` and `4000`, is `limits.max_live_subagent_threads`, and its environment variable is `CMA_LIMITS__MAX_LIVE_SUBAGENT_THREADS`.